Platform availability for Claude vision (image input) is stable on all seven of these: the Claude API, Claude Platform on AWS, Microsoft Foundry, Claude Models on Google Cloud (Anthropic managed), Claude Models on Google Cloud (Google managed), Amazon Bedrock, and Amazon Bedrock (bedrock-runtime). Three carry restrictions. Both Amazon Bedrock platforms take only base64 image sources, meaning images encoded into the request body, and have a lower total request size. The Google-managed platform is also base64-only, with a request size limit below the Claude API's.